**Q: I'd rather not mount a PEM file for signing agent tokens in self-hosted Claude Managed Agents. Is `key_file` the only choice?**

Two other settings keep the agent identity private key out of files. This is the key your server uses to sign the short-lived tokens that name each agent.

- `key_secret` uses your secret manager.
- `kms_key` uses a key management service, either AWS KMS or Google Cloud KMS.

The standard setup points `key_file` at `/run/cma-server/agent-identity/signing-key.pem`, which means a file supplied through a Docker Compose volume or a Kubernetes Secret. The configuration reference for self-hosted Claude Managed Agents describes both `key_secret` and `kms_key`, so check it for the values each one takes.